The Zoom plugin, a partner-built Claude plugin in Anthropic's knowledge-work-plugins repository, lists platform-specific requirements for iOS and Android in its known-limitations reference. On iOS, a Zoom integration requires camera and microphone entitlements, and background audio requires special configuration. On Android, it requires runtime permissions for the camera and microphone, and ProGuard rules may be needed.